In the middle of reviewing one client's agreement, a solo practitioner takes a call from a new client and sets up that engagement on the spot. He wonders whether he has just been moved off the work in front of him. He has not. After the intake for `/commercial-legal:matter-workspace new <slug>`, the `matter-workspace` skill in the commercial-legal plugin of Anthropic's claude-for-legal repository tells Claude to write `matters/<slug>/matter.md` from a template, seed `history.md` with a single "Opened" entry, and create an empty `notes.md`. The skill says not to auto-switch to the new matter. Claude is to ask instead: "Want to switch to `<slug>` now? (`/commercial-legal:matter-workspace switch <slug>`)". Until he chooses to switch, his active matter stays the same.